An engineering manager, Kofi, knows that his Claude Enterprise organization enabled HIPAA some time ago. His developers ask whether their terminal coding work falls under the company's Business Associate Agreement (BAA) with Anthropic, as chat does.

The answer depends on which configuration the organization has. Once HIPAA is enabled, it is one of three: chat only, Claude Code and Cowork (local mode), or unified. Kofi's organization is on chat only, where the BAA covers chat. It doesn't cover Claude Code (local mode), meaning the terminal and the Code tab of Claude Desktop, unless the organization has zero data retention (ZDR) for Claude Code.

Chat only also leaves these uncovered: Cowork (local mode) in Claude Desktop, Claude Code cloud sessions, scheduled tasks in the cloud, Remote Control, and Cowork in the cloud. Unified Claude, which combines chat and Cowork, isn't available under chat only.